Plotly Express, imported as `px`, is what the data-visualization skill in Anthropic's Data Analyst plugin uses for interactive charts. Its line example plots `value` against `date`, colored by `category`, sets `hovermode='x unified'` and writes the result to `interactive_chart.html`. Its scatter example passes `color`, `size` and `hover_data` arguments to `px.scatter`.

```python
import plotly.express as px

fig = px.line(df, x='date', y='value', color='category',
              title='Interactive Metric Trend',
              labels={'value': 'Metric Value', 'date': 'Date'})
fig.update_layout(hovermode='x unified')
fig.write_html('interactive_chart.html')
fig.show()

fig = px.scatter(df, x='metric_a', y='metric_b', color='category',
                 size='size_metric', hover_data=['name', 'detail_field'],
                 title='Correlation Analysis')
fig.show()
```